**The new operator authenticates but can't bill anyone**

Normally, a freshly selected operator service account can still bill the linked customers of a Linked billing app (a beta feature on the Claude API) with its own credential. There is one exception: an app set up so that only customers' own access tokens can bill. For such an app, requests as the new account don't bill linked customers, and billing through tokens comes back by linking again each customer whose tokens are used. The app is in this state when operator-only authentication has been turned off.